**I'm new to hookify and opened its sensitive-files example. What are the settings at the top, and where does the warning text come from?**

The block between the `---` lines is YAML frontmatter, which holds the rule's settings. In the `warn-sensitive-files` example from the hookify plugin (repository anthropics/claude-plugins-official), it reads:

```yaml
---
name: warn-sensitive-files
enabled: true
event: file
action: warn
conditions:
  - field: file_path
    operator: regex_match
    pattern: \.env$|\.env\.|credentials|secrets
---
```

Five fields are set: `name` is `warn-sensitive-files`, `enabled` is `true`, `event` is `file`, `action` is `warn`, and `conditions` is a list. The warning text comes from the markdown body beneath the closing `---`, which hookify shows as the message when the rule matches.